`claude-opus-4-8` identifies Claude Opus 4.8, and its Claude Models API record sets out the model's limits and features. The context window (`max_input_tokens`) is 1,000,000 tokens and the maximum output (`max_tokens`) is 128,000 tokens. Image input, structured outputs and adaptive thinking are marked as supported, as are effort levels that include `low` and `max`. The `enabled` thinking type is marked as not supported for Claude Opus 4.8.